**Q: We add fresh conversations to our eval dataset every week. Fine to run the post-fix arm of our preserved-thinking test on the newest version?**

No. The A/B/C validation for a preserved-thinking migration on the Claude API runs on one frozen set of inputs, shared by all three arms. Those arms are today's harness (Arm 1), today's harness with `drop_block` (Arm 2), and the fixed harness with `drop_block` (Arm 3), where `drop_block` discards thinking blocks invalidated by history edits rather than returning an error. Arm 1 reuses your eval's existing score, so hold Arms 2 and 3 to the inputs behind that score. This holds for any model with preserved thinking, Claude Mythos 5.1 and Claude Opus 5.5 included.